**I run a small in-house team and I'm new to this. Who helped shape Claude for legal teams, and would Claude start out knowing anything about how we work?**

According to Anthropic, Claude for legal teams was designed with input from in-house teams, law firms and legal tech partners. What Claude knows about your organization depends on what you give it. You can drop in your playbooks and guidelines so that Claude knows your organization and preferences on day one, and you can edit and steer the work at any time. To tune Claude to your industry, there are legal plugins, which combine tools, skills and integrations.